A spreadsheet tracks when each dependency of a car-rental damage-report summarizer stops working. For the Claude row, the developer copied a retirement date from the Claude API schedule, although the service calls Claude through Claude Models on Google Cloud (Google managed).

That date may be wrong for this service. Google sets the lifecycle dates for the models served on this offering, and they can differ from the Claude API schedule. The current retirement date for a model is on Google Cloud's "Anthropic Claude models on Agent Platform" page: https://docs.cloud.google.com/gemini-enterprise-agent-platform/models/partner-models/claude.

Picking the replacement takes a second check, because different regions offer different Claude models. The same Google Cloud page shows what a region offers, and so does a search for "Claude" in Model Garden (https://cloud.google.com/model-garden). The developer replaces the copied date with Google's and confirms the successor model's regional availability.